`ant profile list` shows which `ant` CLI profile is active by marking it `*`. Check it before an `org:admin` login, since that login makes `admin` the active profile. Managed Agents resources in Anthropic's beta Terraform provider need a workspace login on the Claude API, so reactivate the noted profile afterwards. If none or `admin` was marked, activate another workspace login, and if no workspace login exists, run `ant auth login --profile default`.

```bash
ant profile list
ant auth login --profile admin --scope org:admin --base-url https://api.anthropic.com
ant profile activate <profile>
```